# Code review: a release helper script and its notes, checked against Claude Code 2.1.311

The submitted script runs without a terminal:

```bash
#!/bin/bash
claude ultrareview --trust-workspace main
```

**Comment 1: argument order.** The flag itself is needed. Claude Code 2.1.309 (October 22, 2026) made `claude ultrareview` require workspace trust, and without a terminal to ask on, the command refuses. But `--trust-workspace` takes no value, and a base branch or PR number belongs before it:

```bash
claude ultrareview main --trust-workspace
```

Setting `CLAUDE_CODE_DISABLE_ULTRAREVIEW_TRUST_CHECK=1` is the alternative to passing the flag.

**Comment 2: the undo claim.** The accompanying notes say that when Claude bumps the version with the command below, `/rewind` can undo it.

```bash
sed -i 's/1.4.0/1.5.0/' VERSION
```

That stopped being true in 2.1.309. The release changed `sed -i` to receive the standard Bash permission prompt and run exactly as written, where it had shown a simulated file-edit preview. Like other edits made through Bash, it is no longer restored by `/rewind`. Please remove the claim and describe another way to revert the file.

**Comment 3: the retry claim.** The notes also say that Code Review "keeps retrying until it works". Version 2.1.311 (October 26, 2026) added a single automatic retry, for a review whose session fails to start because of a transient server fault, and the check run mentions it. When the model is still unable to analyze the change on the automatic retry, the check run says that no further automatic review will start. The notes should tell readers to look at the check run instead of waiting for more attempts.